A museum produces its audio-guide scripts in a dedicated Claude workspace, and the developer wants a startup check that prints whatever caps someone placed on that workspace. The Rate Limits API, part of the Admin API, answers this at `/v1/organizations/workspaces/{workspace_id}/rate_limits`, which returns the overrides stored on one workspace. In the Python SDK, the workspace ID is the argument to `list`:

```python
import anthropic

client = anthropic.Anthropic()

rate_limits = client.organization.workspaces.rate_limits.list(
    "wrkspc_01JwQvzr7rXLA5AGx3HKfFUJ"
)

for entry in rate_limits:
    print(entry.group.type)
    for limit in entry.limits:
        print(f"  {limit.type}: {limit.value}")
```

No paging code is needed, because the `for` loop requests further pages by itself. The default client reads the Admin API key from `ANTHROPIC_API_KEY`. A key scoped to a single workspace, including a workspace key, doesn't work for this call.